A retailer's inventory agents run on a self-hosted Claude Managed Agents server that identifies callers by an `employee_id` claim. After that change, the developer notices that agent tokens, which the server's agent identity feature signs, no longer carry `actor_sub` or `actor_iss`.

The cause is `stable_subject`, a field of the `auth.issuers` entry for the OpenID Connect issuer. It applies only when `subject_claim`, the claim that identifies the caller, is something other than `sub` or `oid`. Its default is `false`, and with `false` agent tokens leave out those two claims.

```yaml
auth:
  issuers:
    - name: retail
      issuer_url: https://login.example.com
      audiences: [inventory-agents]
      subject_claim: employee_id
      stable_subject: true
      roles:
        - group: planners
          role: user
```

Setting `true` is a confirmation that the provider never changes a person's value of the claim and never hands it to somebody else. The server does not verify this, so the developer should first ask whether employee numbers get reused.